Per-user Claude Tag figures from the Claude API do not add up to the Claude Tag counts in `/summaries`, because Slack users without a linked Claude account are counted only there. For linked users, List User Activity (`GET /v1/organizations/analytics/users`, beta, for Claude Enterprise organizations with a `read:analytics` key) reports Slack activity through `active_day_count` and `active_message_count`, as its example response shows. Both values live in `claude_tag_metrics`, which is missing from responses on deployments without Claude Tag reporting.